**`ListAccountCost` is account-scoped and sits under `/v1/organizations`, so it must be a Management event in CloudTrail, yes?**

It is a Data event. On Claude Platform on AWS, neither the account scope nor the route prefix tells you the class. CloudTrail treats a specific set of actions as Management events (control-plane operations): vault, webhook, workspace, external key, telemetry destination, compliance and rate limit increase request actions. All others are Data events, the class for high-volume, data-plane operations.

Data events include inference, batch, model, file, skill, user profile, and usage and cost actions, plus the Claude Managed Agents actions other than vault and webhook ones. `ListAccountUsage` therefore falls in the same class as `ListAccountCost`, and so does `CreateUserProfile`, another account-scoped action.